**Same here-string quoting for both MCP tunnel files in PowerShell?**

They differ. The Windows instructions for the local MCP tunnel stack on Claude Platform (research preview) use `@"..."@` for `config/mcp-proxy.yaml`, which contains `$env:TUNNEL_DOMAIN`:

```powershell
@"
listen_addr: ":8080"
tunnel_domain: $env:TUNNEL_DOMAIN
tls:
  cert_file: /data/tls.crt
  key_file: /data/tls.key
routes:
  echo: http://hello-mcp:9000
"@ | Set-Content -NoNewline -Encoding ascii -Path config/mcp-proxy.yaml
```

Set `$env:TUNNEL_DOMAIN` to your tunnel's **Domain** from the Claude Console before running it. For `docker-compose.yaml`, the here-string is the single-quoted kind: it opens with `@'` and its last line is this one:

```powershell
'@ | Set-Content -NoNewline -Encoding ascii -Path docker-compose.yaml
```

Only the quoting and the `-Path` value change. Both files are written by piping to `Set-Content -NoNewline -Encoding ascii`.